**Environment created. How do I attach it to a Managed Agents session in Python?**

Supply the environment's ID when you create the session. In Claude Managed Agents (beta), the environment is the sandbox configuration, and the session refers to it through the `environment_id` parameter, which takes a string:

```python
session = client.beta.sessions.create(
    agent=agent.id,
    environment_id=environment.id,
)
```

In this Python SDK snippet, `agent` and `environment` are objects you created earlier. Note that the call passes `environment.id`, the ID string, and not the environment object itself. The same ID can be reused for each new session you start, and every session gets its own isolated sandbox.